Marco Di Dio Roccazzella, Global Managing Director of JAKALA's Data and AI Business Line, characterized the status of AI at the Milan-headquartered company in Anthropic's case study. "AI at JAKALA is not a pilot anymore," he said. "It is the default operating mode of the company." At JAKALA, Claude runs across 3,000+ employee seats and inside the production agents that the company deploys in client environments.